A backup-monitoring agent keeps a file of lessons between sessions. It now contains entries such as "never retry" and "never delete files," and nobody on the team remembers writing half of them. A migration to Claude Fable 5.2 is scheduled.

Memory files, notes, and instruction files gather cautions over time, and the model might have written some of them itself. Claude Fable 5.2 follows instructions closely and treats one containing "never" as absolute, so the file needs cleaning before the move.

Delete each caution whose reason no longer holds. Rewrite the absolute rules that remain so they state their scope and reason. "Ask for approval before deleting files" leaves the model responsible for an action that "never delete files" forbids outright. If a system is already stuck, consider restarting it with trimmed memory and notes. Keep your own confirmation step for risky or irreversible actions.